Moving a model gateway from `anthropic-messages` to another request format turns streaming off on a self-hosted Claude Managed Agents server, unless you have set it explicitly. Streaming means the server sends the format's streamed call, so output comes in while the model generates it. Only `anthropic-messages` does that by default; `bedrock-invoke` and `vertex-raw-predict` do not. To get streamed replies with those two under `inference.provider: gateway`, enable `inference.gateway.streaming`, also available as `CMA_INFERENCE__GATEWAY__STREAMING`:

```yaml
inference:
  gateway:
    streaming: true
```